**Q: I'd like proof that sessions refuse to start when the self-hosted Agent Proxy is down. Can I just shut it off any time and try?**

Not any time. Run this check last, and only while no other runner uses the proxy, because an outage can interrupt running sessions. Skip it on runners that set `SELF_HOSTED_RUNNER_SKIP_AGENT_PROXY_CHECK=1`.

To test Claude Code's self-hosted Agent Proxy (public beta), stop the proxy and start a session at claude.ai/code in your self-hosted environment. The check passes when the session doesn't start and the runner's log or the session's error contains `the self-hosted agent proxy at`. A new Kubernetes pod fails earlier, at its init container, and shows `Init:Error` or `Init:CrashLoopBackOff`. Start the proxy again afterward.